**Plugin tests that used to pass silently**

A Claude Code plugin test that passed before October 6, 2026 could fail afterward with no edit to the test. Earlier versions let a test pass when the engine refused a stub answer, or when an `expect` failed within a hook registered by the test. Version 2.1.292 turned both cases into failures. The command whose behavior changed was:

```
claude plugin test
```